Introduced with `web_fetch_20260318`, the `response_inclusion` parameter of Claude's web fetch tool governs how fetch result blocks show up in the API response. It applies in one situation: a completed code execution call in the same response consumed the fetch result. The default value is `"full"`, and the alternative, `"excluded"`, drops those nested blocks. Earlier tool versions don't support it, and neither do Microsoft Foundry deployments hosted on Azure, which offer only `web_fetch_20250910`.